Tool runner is the name of the beta helper in the Claude API SDKs that manages the tool-use loop on your behalf. Whenever Claude requests one of your tools, the runner invokes the matching function automatically. That is convenient for a lookup like `get_weather`, but it carries risk for a tool like `send_email`. Any tool with side effects, including one that sends emails, modifies a database or makes a financial transaction, needs its inputs validated, and its destructive operations need to wait for human approval.